Which coins are trending today, which have gained or lost the most, and which sectors and narratives, such as DeFi (decentralized finance), are in the lead are all market-wide questions. So is a request for a global snapshot of the overall crypto market. According to its listing in the Claude marketplace, the tool set that answers these questions inside Claude is the CoinGecko connector.